The `timeout` option of the Anthropic TypeScript SDK limits how long each attempt of a request can take. Its value is in milliseconds, and without it requests time out after 10 minutes. Set it on the `Anthropic` client to change the default for all requests, or supply it in a method's second argument to override the limit for one call.

```typescript
const client = new Anthropic({
  timeout: 60 * 1000 // 1 minute for each attempt
});
```